A farm-advice agent streams its Claude API responses, yet it sits idle until each stream ends before fetching soil readings and rainfall records. The first request for data was complete well before that point.

In a streamed response, each tool call ends with its own `content_block_stop` event. The loop can start an independent, read-only tool at that event instead of waiting for the whole response. Two safeguards apply. Validate the parsed input against the tool's schema before starting the tool, and discard the result if the response then ends with any stop reason other than `tool_use`.

The usual rule is to check the stop reason before running a tool, and this technique is a deliberate exception, which is why it is limited to read-only tools. The agent's tool for switching on irrigation must wait for the stop reason.